An air quality monitoring app gives Claude a sensor-history tool that is slow, so the handler always replies "still running" first and sends the data later. Then the developer lets Claude write scripts that call the same tool in a loop, and that handler no longer fits.

With programmatic tool calling on the Claude Messages API, look at the `caller` field of each `tool_use` block. When it names code execution, Claude's code made the call, and such a call can't be async. The handler must finish the sensor query and answer with a final result rather than a running one. The message isn't limited to that answer: a late result of a different call, one that started earlier as an async call, can go in the same message. User text can't, as long as the run of Claude's code is unfinished.